**Verifier vs. challenge in Zoom PKCE. Which is which?**

The Zoom plugin's OAuth skill, in anthropics/knowledge-work-plugins, describes two linked values used in PKCE (Proof Key for Code Exchange). The `code_verifier` is a random string, 43 to 128 characters long, that your app generates and keeps secret. The `code_challenge` is the SHA256 hash of that verifier, and it is the value sent to Zoom during authorization. So the verifier is the original and the challenge is derived from it. The guide's sample pair is a verifier of `dBjftJeZ4CVP-mB92K27uhbUJU1p1r_wW1gFWFOEjXk` and a challenge of `E9Melhoa2OwvFrEMTJguCHaoeK1t8URWbuGJSstw-cM`.